`max_tokens` limits and cost estimates both need a second look when Messages API code moves to Claude Haiku 5.5 from an earlier Haiku model. Claude Haiku 5.5 counts the same text as more tokens, so prompts have to be recounted. Large images count as more visual tokens too, which raises cost. A third change affects requests that leave out the `thinking` parameter: on Claude Haiku 5.5, such requests run with adaptive thinking.